**Fixing "This role is already connected in the bundle" in Claude Tag**

The Claude Tag error "This role is already connected in the bundle" is resolved without creating a new connection. Find the access bundle that already holds the AWS role and apply that bundle wherever the role is needed. The **Cloud roles** table on the **Federated agent access** page has an **Access bundle** column, which shows the bundle for each connected role. Repeating the connect dialog doesn't help, since a role gets only one connection.